**Is /write-query the command in Claude's Data plugin for getting SQL written? That's my guess from the name.**

Your guess is correct. In the Data plugin for Claude, available through the Claude plugin marketplace, `/write-query` is the slash command that produces optimized SQL following best practices. The plugin as a whole is described as writing SQL for any dialect, and it covers SQL best practices across dialects. It is one of six commands in the plugin; ad-hoc data questions have a separate command, `/analyze`, and charts and dashboards have their own as well.